**Extended thinking with a caller-set budget: how Terraform reports it**

Extended thinking in which the caller sets `budget_tokens` goes by the thinking type 'enabled'. Whether a given model accepts that type can be read from Terraform: the Anthropic Terraform provider lists models through its `anthropic_models` data source, and each model entry carries a read-only Boolean `supported` for this type. The attribute that contains it is `items.capabilities.thinking.types.enabled`.

```text
items.capabilities.thinking.types.enabled
  supported  (Boolean, read-only)
```